More than 10 randomized controlled trials, some of them studies by MIT's J-PAL, and recognition from the World Bank as one of the best investments in education: these two forms of outside validation belong to the methods of Pratham, an education nonprofit that began in India. Both claims appear in the Claude customer case study that describes Pratham's work.